**When a Claude project thread becomes visible to others**

Other people get to read a thread from someone's personal Claude project only after its owner has shared it by link; before that moment it remains private. This rule belongs to the beta feature called "Share project threads by link," which Claude's changelog announced for Pro and Max plans on November 13, 2026.